A junior developer at an asset manager, Farid, plans to decode the sign-in token himself and write a few lines to confirm it is genuine. His service supplies per-user settings to the Claude for Office add-in, and he asks a teammate where the keys come from.

To verify the signature of the Entra JWT that reaches a bootstrap endpoint, the handler needs Microsoft's JWKS, its published set of keys, at:

```
https://login.microsoftonline.com/<TENANT_ID>/discovery/v2.0/keys
```

The bootstrap command of the `claude-for-msft-365-install` plugin advises against writing the verification yourself, saying that "Hand-rolled JWT verification is where security bugs live." It recommends a library for each platform: `jose` for Node, `PyJWT` + `cryptography` for Python, and `Microsoft.IdentityModel.Tokens` for .NET. Farid's handler is in Python, so he uses `PyJWT` with `cryptography` and points verification at that URL with his company's tenant ID.